Turning raw data into clear stories for stakeholders is the stated aim of a plugin whose coverage spans four areas. They are data profiling, statistical analysis, SQL best practices across different dialects, and pre-delivery validation, which checks an analysis before its results go out. The plugin is Data, listed for Claude at claude.com/marketplace/plugins/data.